**Hyper-V port reservations and MCP sign-in on Windows**

On a Windows host, Hyper-V can reserve port ranges that cover the ports Claude Code chooses from for an MCP OAuth callback listener. Claude Code releases older than v2.1.268 had no fallback to an operating-system-assigned port, so failing to bind their self-picked ports was enough to end the sign-in to a remote MCP server. The error they showed in that case was `No available ports for OAuth redirect`. The fallback is present from v2.1.268.